On Monday, Tomasz entered the public address at which his MCP server should reach his testing tool with event notifications. On Tuesday he relaunched the tool and found the field empty, though the other values in the dialog were still there. Nothing is broken. In the MCP Inspector web client, the **Webhook receiver (Events)** field in **Client settings** holds the public address of the Inspector's webhook receiver, and it's the one client setting that the Inspector doesn't save. The value lasts for the life of the process.

The other client settings persist: they go to `client.json`, with the enterprise identity provider's client secret kept in the secret store. Tomasz therefore opens **Client settings** from the header after each new launch of the Inspector and types the receiver's public address again.